Supplying an expected content hash while deleting a document from a Claude Managed Agents (beta) memory store uses a different mechanism from updating. An update wraps the hash in a `precondition` object, but a delete doesn't accept that object. The delete request has its own optional parameter named `expected_content_sha256`, which belongs to DeleteMemory, the operation at `DELETE /v1/memory_stores/{memory_store_id}/memories/{memory_id}`.